The `model` argument in Anthropic's Python batch content moderation example is `"claude-haiku-4-5-20251001"`, a Haiku model. A code comment beside it gives the reason for the choice: lower costs. This model receives the single Claude API request whose prompt, `assessment_prompt`, contains all the messages to be assessed.

```python
response = client.messages.create(
    model="claude-haiku-4-5-20251001",  # Using the Haiku model for lower costs
    max_tokens=2048,
    messages=[{"role": "user", "content": assessment_prompt}],
)
```